To log the new version's ID and manifest version at the end of a Python release job for a Claude Enterprise plugin, read `id` and `manifest_version` from the object that the upload returns. Open the `.zip` in binary mode, wrap the file handle in a list for `files`, and pass the plugin ID first. The Anthropic Python SDK call that reaches the Plugins API is `client.organization.plugins.versions.create`.

```python
import anthropic

client = anthropic.Anthropic()
plugin_id = "plugin_01Hq3vX8kZcN2mB7pR4tY9wL"

with open("dist/sales-toolkit.zip", "rb") as archive:
    version = client.organization.plugins.versions.create(
        plugin_id,
        files=[archive],
        release_notes="Adds the call-prep command.",
    )

print(f"id: {version.id}")
print(f"manifest_version: {version.manifest_version}")
```